A documentary editor has a large library of interview footage and wants Claude to help her find things in it and pull out organized information. She asks whether the Claude marketplace has anything built for video libraries.

Cloudglue is a plugin in the Claude marketplace made by Aviary Inc. Its listing describes its purpose in one line: "Analyze, search, and extract structured data from video collections using Cloudglue's video understanding platform." That covers her three needs, which are looking into the videos, searching across them, and getting structured data out of them. The work runs on Cloudglue's video understanding platform, and the plugin connects Claude to it.

To get it, she opens the Cloudglue listing at claude.com/marketplace/plugins/cloudglue and selects "Add to Claude", which opens in a new tab.